**Postmortem (illustrative): a verifier that reported missing coverage for a week**

*System.* An hourly job verifies the organization's Access Transparency transparency log, a beta, append-only log read through the Compliance API. A checkpoint is the signed statement of the log's current size and root hash.

*What happened.* An engineer wrapped every outbound GET in a generic disk cache with a fixed seven-day lifetime. The job kept reading the first checkpoint it had stored. That checkpoint's tree size stopped advancing, so each Access Transparency event served afterward looked as though no checkpoint covered it.

*Cause.* The wrapper ignored `Cache-Control`. The seven-day value, `private, max-age=604800, immutable`, belongs only to full tiles and full entry bundles, whose contents never change. Checkpoints arrive with `private, no-store`, as do proofs, keys, partial tiles and error responses.

*Fix.* Every run now downloads the latest checkpoint directly, sending a Compliance Access Key and an API version:

```bash
curl --fail-with-body -sS \
  "https://api.anthropic.com/v1/compliance/transparency_log/checkpoint" \
  -H "x-api-key: $ANTHROPIC_COMPLIANCE_ACCESS_KEY" \
  -H "anthropic-version: 2026-10-21"
```

The reply is a `text/plain` C2SP signed note. The sibling endpoint `/v1/compliance/transparency_log/keys` needs the identical pair of headers but returns JSON.

*Rejected alternative.* One reviewer suggested moving the cache to the company's shared gateway and shortening its lifetime. That breaks two rules. A checkpoint must never be cached, whatever the lifetime. These endpoints also permit caching only by the client that sent the request: `private` is present in every `Cache-Control` value, responses carry `Vary: x-api-key`, and no shared cache belongs in front of them.